Printing a trace link right after a Claude Managed Agents session is created takes two values: the session's ID and the workspace that the API key is in. A key in the Default workspace uses the word `default`, and a key in any other workspace needs that workspace's ID in the same position. For the Default workspace the address is `https://platform.claude.com/workspaces/default/agents/sessions/{session.id}`.

```python
# session was returned by client.beta.sessions.create
workspace = "default"  # use the workspace ID if the key is not in the Default workspace
print(f"https://platform.claude.com/workspaces/{workspace}/agents/sessions/{session.id}")
```